An integration test for a parking-ticket appeal drafter simulates a server failure and expects a single call to Claude. The mock server records three.

Those extra calls are the Claude SDK's automatic retries. By default it repeats a failed request up to two times, for three attempts in all. The count is a client option, and setting it to `0` turns retries off, which is what this test needs. The name depends on the language:

| SDK | Option |
| --- | --- |
| Python | `max_retries` |
| TypeScript, PHP | `maxRetries` |
| Java | `.maxRetries()` |
| C# | `MaxRetries` |
| Go | `option.WithMaxRetries()` |
| Rust | `.max_retries()` |

The production client can keep the default or use another number. The value counts retries after the first attempt, so `1` means two attempts at most.